**Provenance without endorsement**

Crediting httpx-aiohttp in the Anthropic SDK for Python does not signal approval from that library's authors. The SDK's repository states that they neither endorse nor promote anything in the SDK, and that the attribution serves only to record provenance, meaning where the copied code came from. This disclaimer closes the file `src/anthropic/_vendor/httpx_aiohttp/NOTICE.md` in anthropics/anthropic-sdk-python.